`RegisterAccountExternalStorage` connects a storage destination for Enterprise Frontier Safeguards (beta) on Claude Platform on AWS, and five related `aws-external-anthropic` actions cover the rest. `ActivateAccountExternalStorage` runs **Test setup**. `GetAccountExternalStorage` views one destination, and `ListAccountExternalStorages` lists them all. `UpdateAccountExternalStorage` changes a destination's display name. `DeregisterAccountExternalStorage` deletes a destination without deleting the S3 bucket. A custom IAM policy allows all six on `Resource: "*"`.